A retired mechanic named Dovid has been thinking about a mobile bicycle repair service. All he has so far is the idea. He wants to know which web addresses are still free and what a small business like his would need online, and he is reluctant to sign up for anything before he has looked around.

The GoDaddy plugin for Claude suits this early stage. According to its listing in the Claude marketplace, a user can start with a business idea, see available domains, and explore services to get a small business running. The listing states plainly: "No account required." When Dovid finds something he wants, he builds a cart. Payment happens on GoDaddy.com, so the browsing and cart building lead to that site for the purchase.